# Worked Example: From a Company Name to Its Salesforce Contacts

Suppose you know an account is called either Acme or Apex and you want its contacts and its allowed picklist values. The calls below come from the Salesforce API reference in the salesforce-api skill of Anthropic's claude-tag-plugins repository, with paths relative to `/services/data/vXX.0/`.

**Find the account.** SOSL, Salesforce's search language, follows the pattern `FIND {term} [IN searchGroup] [RETURNING objSpec[, ...]] [WITH ...] [LIMIT n]`. Send this as `q` to `GET /search`:

```
FIND {acme OR apex} IN NAME FIELDS RETURNING Account(Id, Name WHERE Industry='Tech' ORDER BY Name LIMIT 10)
```

The explicit `OR` matters, because a multi-word term like `{acme west}` is read as AND. `NAME FIELDS` could be swapped for `ALL FIELDS`, `EMAIL FIELDS`, `PHONE FIELDS` or `SIDEBAR FIELDS`. A name containing any of `? & | ! { } [ ] ( ) ^ ~ * : \ " ' + -` would need each such character escaped with `\`.

**Learn the schema.** `GET /sobjects/Account/describe` returns `fields[]`, `childRelationships[]` and `recordTypeInfos[]`. The response is heavy, so cache it. The relationship name for contacts, `Contacts`, appears in `childRelationships[]`.

**Fetch the children.** `GET /sobjects/Account/{id}/Contacts` uses the relationship endpoint `GET /sobjects/{type}/{id}/{relationshipName}`, which returns child records or a parent record without SOQL.

**Check the picklists.** Describe's `picklistValues` are the unscoped union. For values scoped to one record type, call:

```
GET /ui-api/object-info/Account/picklist-values/012000000000000AAA
```

The ID `012000000000000AAA` is the master record type; substitute another `{recordTypeId}` as needed.